**More names mean more leads**

Every person, channel and file mentioned in a document can become a search term that Claude pursues across connected tools. That is why a kickoff doc or project tracker makes a strong opening resource in Claude Cowork. The prompt should pair it with an instruction to move outward from there, such as: "Follow each person across their channels, emails, and documents they reference. Check data against other sources."